Runs that finished 25–30% faster, and in fewer turns, were the result one customer reported when it compared two models on its everyday spreadsheet suite. The faster model also beat Opus 4.8, the other model in the comparison, at every effort level. In the customer's quotation on Anthropic's Claude for financial services page, the winner is Claude Fable 5.